The productivity plugin is one of Anthropic's Claude plugins in the GitHub repository anthropics/knowledge-work-plugins. It manages tasks, calendars, daily workflows and personal context, so that users spend less time repeating themselves. Its connectors, the links that wire Claude to external tools, cover eight services: Slack, Notion, Asana, Linear, Jira, Monday, ClickUp and Microsoft 365.